**Resuming with `/litigation-legal:cold-start-interview`**

`/litigation-legal:cold-start-interview` is the setup command of the litigation-legal plugin in anthropics/claude-for-legal. When it is run again and finds a paused configuration, the skill tells Claude to greet the user with: "Welcome back. You paused at [section]. Your earlier answers are saved. Pick up where we left off, or start over?" The greeting names the part of the interview where the user stopped and offers both choices. Claude is also told not to re-ask questions that were already answered.